**Aging support tables and mismatched URL overrides**

A browser support table can lag behind the browser versions now in use, and URL overrides set at runtime for JavaScript (JS) and WebAssembly (WASM) can be mismatched. Both are named as compatibility risks for the Zoom Probe SDK (`@zoom/probesdk`) by the partner-built Zoom plugin for Claude in anthropics/knowledge-work-plugins. Its reference "Probe SDK Versioning and Compatibility" words them as "Browser support table age vs current browser versions" and "Runtime JS/WASM URL override mismatches".